# Five mistaken assumptions about Claude Sonnet 5

**"It uses tools about as often as Claude Sonnet 4.6."** By default Claude Sonnet 5 is more agentic. It reaches for tools sooner and more readily runs self-verification loops, in which it checks its own work.

**"Turning thinking off leaves tool use unchanged."** With `thinking: {type: "disabled"}`, Claude Sonnet 5 is less likely to call a tool or to consider searching. A workload that needs tool calls in this mode should carry an explicit nudge in the system prompt.

**"Long agent runs go quiet unless the prompt forces status messages."** Claude Sonnet 5 gives the user regular, higher-quality updates throughout long agentic traces. A rule such as "After every 3 tool calls, summarize progress" is worth removing as a trial. When the updates turn out too long, too short, or off target, describe the update you want and supply examples.

**"A literal model is a worse model."** Literal reading yields precision. Claude Sonnet 5 generally performs better on structured extraction, on pipelines that call for predictable behavior, and on API use cases with carefully tuned prompts.

**"Short feedback is enough to fix a generic design."** On open-ended frontend and design briefs, Claude Sonnet 5 might settle into one consistent house style. That look suits some briefs and can be wrong for dashboards, dev tools, fintech, healthcare, or enterprise apps. Replies such as "don't use that color" or "make it clean and minimal" tend to move the model to a different fixed palette without adding variety. Two methods work reliably: write out a concrete alternative design, or have the model propose options before it builds anything.